Ten members at most can be listed as testers when you open up an unapproved Sign in with Claude OAuth app (beta) that was limited to your Claude Console organization. The rest may be unable to sign in until Anthropic approves the app, which is the delayed cost of starting with members only. Order matters: enter those people under **Test users** first, save second, and publish the app last. The option that you're saving sits under **Who can link** on the **Settings** tab and is named **Test users only**.